Permission requirements in Claude for iOS differ by feature. For Calendar, reading requires permission, while writing an event can go through the system UI (the interface iOS itself provides) without permission. For Location and Maps, permission is required when Claude needs to access the user's location, and the location tool isn't available to members of Team or Enterprise plans at this time. For Reminders, the user is prompted when Claude needs to access reminder lists.